Eleven tools cover work on legal matters and documents from within Claude in one marketplace plugin. Three of them list items (`list_granted_matters`, `list_granted_folders`, `list_granted_documents`), one searches (`search_granted_documents`) and two read (`read_document_text`, `read_original_document`). The remaining five are `add_document`, `request_document_upload`, `update_existing_document`, `move_document` and `create_folder`. This full set belongs to the LawY MCP server, offered through the LawY plugin in the Claude marketplace.